**Q: I'm reconciling charges and found one for a resuming request that ended in a refusal. Is that a billing bug?**

Probably not; it depends on when the refusal came. With Resumable Messages (beta), a resuming request continues a paused turn, and the API replays the incomplete block, the block left unfinished earlier. If the request is refused after the API has begun that replay, you pay for the request's input and for any new output.

The rates that apply are the rates for a refusal partway through the response. The refusal category makes no difference in this case: whichever category the refusal falls under, those same partway-through rates are used.